**The Claude Tag admin page says "Couldn't load Slack scopes." Did someone revoke our Slack app permissions? Do I have to set everything up again?**

Neither. The banner "Couldn't load Slack scopes. Reload the page to try again." means the request that loads your scope list from Claude's backend failed. It isn't a Slack permissions problem, and your configuration is intact. The banner can appear on the **Slack** page or on a workspace or channel page, each opened from the **Channels** tab under **Claude's access** at `claude.ai/admin-settings/claude-tag`. On the **Claude's access** tabs themselves, the same failure reads "Couldn't load Claude's access. Try again." and comes with a **Retry** button.